Finding no sign-out method in the installed SDK or `ant` CLI doesn't stop an administrator from signing a Claude Enterprise member out everywhere. The beta Admin API endpoint accepts a plain, bodiless `POST /v1/organizations/users/{user_id}/sign_out`. One detail that the SDK and CLI normally handle now falls to the caller, and forgetting it earns a 400 whose message spells out the missing value. Alongside the usual key and `anthropic-version`, the hand-built request must include this beta header:

```http
anthropic-beta: admin-user-sign-out-2026-10-08
```